Every morning a data analyst, Kwame, runs the same Claude Code slash command on a different file. A colleague suggests making it friendlier by having it ask which file to use. Kwame already knows the path and would like to automate the run someday.

The plugin-dev plugin's command-development skill sides with Kwame here. It recommends command arguments, values supplied at invocation and read through `$ARGUMENTS` or positional forms such as `$1` and `$2`, instead of the AskUserQuestion tool in four cases: simple values such as file paths, numbers and names; inputs the user already has; scriptable workflows that should be automatable; and fast invocations where prompting would slow things down.

Kwame's command meets all four, so he keeps the path as an argument. The skill recommends AskUserQuestion, which prompts with described options, for other cases, such as decisions that need explanation or multi-select choices.